**Q: Why did Bluenote pick Claude?**

Fatima Sabar, the CEO and Founder of Bluenote, a company that builds AI agents for life sciences organizations, gave the reason in Anthropic's case study: "What brought us to Claude was deep alignment around reliable and responsible AI." She tied that to the demands of her industry and named four areas where the standard is strict: "In life sciences, the bar is extremely high for accuracy, traceability, interpretability, and data provenance." The case study adds that Bluenote partners with AI leaders who share its commitment to responsibility and precision.